How does code get the closing reply from a Claude API request that involves tools? With the Anthropic TypeScript SDK, put `await` in front of the tool runner, the method that passes inputs to tools and results to the model. The awaited value is the final message, and its `content` holds the output. Reach the method through the beta namespace, as `anthropic.beta.messages.toolRunner()`.

```typescript
import { betaZodTool } from "@anthropic-ai/sdk/helpers/beta/zod";
import { z } from "zod";

const anthropic = new Anthropic();

const hoursTool = betaZodTool({
  name: "get_opening_hours",
  inputSchema: z.object({ branch: z.string() }),
  description: "Get the opening hours of a library branch",
  run: (input) => `${input.branch} is open from 9 to 5`
});

const finalMessage = await anthropic.beta.messages.toolRunner({
  model: "claude-opus-5-6",
  max_tokens: 1000,
  messages: [{ role: "user", content: "When is the Riverside branch open?" }],
  tools: [hoursTool]
});
console.log(finalMessage.content);
```